**Is `project_count` the number of Claude Design projects the person saw on their screen when they agreed to the move?**

Not necessarily. The field belongs to `design_project_statement_accepted`, the Compliance API activity (`GET /v1/compliance/activities`) logged when a member at a HIPAA organization chooses to move Claude Design projects to claude.ai artifacts after being shown a statement. `project_count` gives the number of projects on the migration's list at the moment the member made that choice. The page in front of the member may have displayed more projects than that. The field is optional, and it is absent where no list existed, so code that reads it has to handle a missing value.